The value an Anthropic federation rule matches in `oid` comes from the user-assigned managed identity you make with `az identity create` for Entra Workload Identity on Azure Kubernetes Service. That identity also has a Client ID (`--query clientId`), which belongs in the Kubernetes service account annotation and is injected into the pod as `AZURE_CLIENT_ID`. For the Claude API rule's `oid`, use the other ID, the Object (principal) ID, returned by `--query principalId`:

```bash
az identity show \
  --resource-group <RESOURCE_GROUP> \
  --name claude-inference-identity \
  --query principalId -o tsv
```